**Task dependencies in Claude Code agent teams**

A task dependency makes one task in an agent team wait on others. Until those other tasks are completed, the dependent task shows as blocked in the team's shared task list. Blocked status doesn't prevent assignment: you or the team lead (the main session) can still assign a blocked task. Claude Code manages dependencies automatically, so when a teammate completes a task that others depend on, the dependent tasks are unblocked with no action from you. Agent teams are experimental and stay disabled unless `CLAUDE_CODE_EXPERIMENTAL_AGENT_TEAMS=1` is set.